Six months separated one of Anthropic's deprecation announcements from the retirement that it scheduled: the notice went out on January 21, 2025, and the retirement came on July 21, 2025. During that window, developers on the Claude API could migrate while the affected models still worked. After it closed, requests to them began to fail. Three models were covered by both dates: Claude Sonnet 3 (`claude-3-sonnet-20240229`), Claude 2.1 (`claude-2.1`) and Claude 2 (`claude-2.0`). Amazon Bedrock, being partner-operated, sets retirement schedules of its own.